**My `claude -p --input-format stream-json` job died with "input carried over 256M characters with no newline". What limit is that?**

Claude Code caps how much stdin it holds while waiting for a newline in a `claude -p --input-format stream-json` run. The budget is 268,435,456 characters, written as `256M` in the message. When your program sends more than that with no newline, Claude Code stops buffering, prints the error to stderr, and exits with code 1:

```text
Error: stream-json input carried over 256M characters with no newline. Each stream-json message must be a single newline-terminated JSON line: either the producer is not newline-terminating its messages, or one message exceeded this budget.
```

One message that is larger than the budget on its own trips the same check, even if your producer ends its lines properly.